After a codegen update to Anthropic's official C# SDK, one cleanup step falls to the contributor: removing `[Fact]` again from wrapped services, meaning generated `*ServiceTest` methods that a `*MultiClientTest` wrapper runs against every client flavour. The generator puts the attribute back on each method it regenerates. No test failure in `anthropic-sdk-csharp` forces the fix, since the check that covers this case prints a warning rather than failing. That check is `GeneratedTestConformanceTest`.